A Claude API stream can contain a thinking event with no text but with a number attached, like this one:

```sse
event: content_block_delta
data: {"type":"content_block_delta","index":0,"delta":{"type":"thinking_delta","thinking":"","estimated_tokens":150}}
```

Here the block at `index` 0 reports roughly 150 new reasoning tokens. The number sits inside `delta`, next to `type` and `thinking`, under the name `estimated_tokens`. That field is part of a beta feature, the estimated token count, and it appears when the request sends the `thinking-token-count-2026-05-13` beta header.